**Do Anthropic's data lifecycle controls reach the tool outputs my worker writes to disk?**

*Newbie here! My self-hosted worker for Claude Managed Agents logs conversation text and tool results for debugging. The folder keeps growing, and I wondered whether Anthropic expires any of it.*

None of it gets expired by Anthropic. In Claude Managed Agents (beta), session content is outside Anthropic's data lifecycle controls from the moment it reaches your self-hosted worker, so Anthropic cannot enforce data retention in your environment. It also has no visibility into what the worker does with that content after delivery.

Conversation content and tool outputs pass through your worker and stay in your environment. Retaining, redacting, or deleting them according to your own policies is your job, and that includes the debug folder.